**Renamed my duplicate tool in `tools` to get rid of `Tool names must be unique`. Is that the whole job?**

It's half of it. The Claude Messages API returns that 400 `invalid_request_error` when two entries in `tools` share a name, so giving one of them its own name is the first edit. The second is in the conversation history: rename that tool's earlier calls in `messages` as well.

Suppose two custom tools were both called `lookup`, and you rename one to `lookup_order`. Update its definition in `tools`, then go through `messages` and change `lookup` to `lookup_order` in each earlier call that belonged to that tool. The same two edits apply when the duplicate is a custom tool named `wait` next to the wait tool for async tools.